Deciding whether run transcripts belong in the repository should rest on measured sizes. Two totals of files and bytes are needed: one for the eval's artifact directory `.claude/hillclimb/<flow>/` including `traces/`, and one excluding it, with the runner and input files counted as well. Taking these counts comes ahead of the commit question in the claude-api skill's `/claude-api build-eval` workflow for Claude apps.